**A quotation for a story on under-resourced classrooms**

A journalist is writing about students who have no trained subject teachers nearby. She needs an accurate, attributed line from someone who leads a large education organization on what AI could mean for them.

Madhav Chavan, co-founder of Pratham International, offered one in Anthropic's customer story on Pratham: "AI tools like Claude give us a way to reimagine learning for students who do not have access to advanced educational resources."

The context is Pratham's Anytime Testing Machine (ATM), which uses Claude to grade handwritten practice exams and give personalized feedback. One group concerned is Pratham's Second Chance program, which helps young women who dropped out of school prepare for India's 10th-grade board exam and serves women without access to trained subject-matter instructors. The journalist should attribute the words to Chavan by name and title, as his view.